**Troubleshooting: A Claude Cowork Rollout Shows Little Value**

**Symptom.** Claude Cowork has launched, but the "is it paying off?" metrics are weak. There are few named wins per cohort and few workflows running on Claude.

**Where to start.** Check the upstream metrics before the value metrics. Rollout success is judged by whether people are using Cowork, how deeply they use it, and whether it pays off, and a poor result on the last question almost always originates in one of the first two. Review activation rate (logged in / licensed) and return rate, then sessions per active user and uptake of connectors, skills and plugins.

**Possible cause: users are chatting instead of delegating.** When enablement is missing, people may see no difference between Claude Cowork and Chat. They prompt back and forth toward an answer and never hand off a task.

*Fix:* Aim training at the habit of delegation. Users should practice describing a task, giving Claude the context and tools it needs, and returning to finished work.

**Possible cause: approved connectors are not linked.** Connectors link apps and services to Claude so that it can retrieve data and take actions in them. Approval by an administrator is often not the final step, because many connectors stay unusable until each user links their own account. Low connector uptake may reflect users who never completed that step.

*Fix:* Announce each connector when it is approved and live. If it requires individual OAuth setup, meaning that each person authenticates separately, include directions for authenticating in the announcement.

**Confirming recovery.** The answers to all three questions should improve week over week.